In October 2026, Nadia, a sales operations analyst, opened Excel on her Windows PC and found that her earlier conversations with Claude were gone, along with the skills she had uploaded. She suspected that she had deleted something by accident and filed a help desk ticket.

Her symptoms matched a known issue with Claude's Office add-ins (Claude for M365). After the September and October 2026 Microsoft 365 updates on Windows, some users were missing their chat history and uploaded skills in the Claude add-in. The problem was reported for Windows and affected some users, not all of them. Anthropic was working with Microsoft to solve it, and in the meantime pointed to guidance on what users and their IT teams could do. The help desk could compare her update history with those two months.